Claude Tag is Claude working in a team's Slack, available on Team and Enterprise plans. Whether it replies without a mention depends on where the message is posted. In a one-to-one direct message (DM), it replies wherever DMs are enabled. In a thread it has already joined, it keeps replying until someone quiets that thread. For a top-level message in a channel, it answers unprompted only sometimes, when it judges that it can answer the question or pick up the task. A top-level message in a group DM that includes Claude is treated like one in a channel.